A recipe site drafts short dish introductions with Claude Haiku 4.5, and an old line of its request code sets `top_k`. The editor asks the developer whether every draft carries a mark showing that AI wrote it.

The release notes of November 16, 2026 reported that text from Claude Opus 4.6, Claude Opus 4.5, Claude Sonnet 4.5, and Claude Haiku 4.5 carried Anthropic's text watermark on supported platforms. The Help Center article "How Claude marks AI-generated content" lists those platforms.

One exception matters here. If a request to any of the four models sets `temperature`, `top_p`, or `top_k` to a non-default value, the text might not carry the watermark. The developer cannot promise the mark on these drafts while `top_k` is non-default, and should leave all three settings at their defaults to stay outside the exception.